**Q: So here's our situation: we've got both Xero and QuickBooks connected right now. What does the business pulse do with two sets of books? Add them up?**

It doesn't add them. The rule in the business-pulse skill, part of Anthropic's Small Business plugin, is "Two ledgers connected: read both, total from one." The skill tells Claude to ask the owner which ledger is the source of record and to state that choice in the pulse's Appendix. Totals for cash, revenue, and AR (accounts receivable) then come from that ledger alone. The second ledger is still read, but it supplies only what it uniquely holds. If you name Xero as the source of record, for example, all three totals come from Xero and QuickBooks contributes only information that Xero lacks.